A polling script at a bookkeeping-assistant vendor wakes up every hour, lists a storage folder, and emails the on-call person if a new report about a flagged conversation has appeared. The vendor serves Claude to accounting firms through Amazon Bedrock and would like a push-style alert instead.

Those reports are Safety Cases from Enterprise Frontier Safeguards (EFS), which keeps retained prompts and responses in customer-controlled storage. On Amazon Bedrock, Safety Cases come only as files: when automated review finds possible misuse, a Case file listing the flagged transcripts appears in the bucket under `review-cases/`. For alerts on new Cases, use S3 event notifications on that bucket.

Prompt alerts matter because whoever holds the bucket should save a response as `review-responses/CASE_ID.json` within 7 calendar days of the Case's arrival. If Cases go unanswered and Anthropic can't reach the platform, the end customer might lose access to the models that EFS covers.